**When a Slack thread drops back to standard speed**

A thread that had been answering quickly returns to standard speed after a restart or anything else that replaces its session. A request to change models has the same effect, and so does an explicit command:

```text
@Claude !fast off
```

Each of these ends fast mode, Claude Tag's faster and costlier-per-token setting on Team and Enterprise plans. The setting is per thread, so newly started threads do not inherit it.